An organization that manages its API keys through the Claude API has six operations available: listing the keys, retrieving one key, updating a key, enabling it, disabling it and revoking it. All six share one path prefix. Only the list call uses that prefix alone, while the other five address one particular key by placing its ID after it. The shared prefix is `/v1/organizations/api_keys`.